A daily sales report from Claude can be shaped from both turns of the conversation. First, the `User` message lays out the whole XML structure with placeholders, with `<summary>`, `<top_products>`, `<regional_performance>` and `<action_items>` inside `<report>`. Second, the developer starts the `Assistant` message with the first lines of that structure:

```xml
<report>
    <summary>
        <metric name=
```

The approach combines a format template with prefilling. It needs a model that supports prefilling, which excludes Claude Mythos Preview and Claude 4.6 and later models.